A READY count of 0 from `kubectl -n cma get sandboxwarmpool cma-sandbox` is normal for Claude Managed Agents sandboxes on GKE, whereas on other clusters the count should climb to 2. That check follows the install command, which does not return until the dispatcher is ready because of its `--wait` flag. The command installs the `cma-sandboxes` chart from its OCI address:

```sh
helm install cma oci://us-docker.pkg.dev/anthropic-public-registry/sandboxes/charts/cma-sandboxes --version <version> --namespace cma -f cma-values.yaml --wait
```